**Running legacy code only where it is safe**

Real data, new accounts, and production or third-party services stay untouched unless they are named in the plan the user approved. Baselines come from two permitted places instead: a local run of the legacy code, or a test environment the user has specified. Servers are shut down by whichever command launched them, and tokens in recorded responses get swapped out ahead of saving. These are the safety rules the Code Modernization plugin's README states for the old system.